**Q: Short on time. For Anthropic's law-student plugin, are same-professor exams the best exam prep thing to upload?**

Yes. Among exam prep materials, the `/law-student:cold-start-interview` skill in claude-for-legal rates old exams from the same professor as the highest signal, and past exams are where `/law-student:exam-forecast` finds professor patterns. Next to those, look for graded essays with professor feedback, which the skill calls "gold" for the writing and IRAC-practice skills. Past outlines are worth adding even when they come from a different subject, because the format transfers. The interview aims for 10-20 items overall and treats more as better for the downstream skills.